A developer building a meeting-notes agent on Claude Managed Agents has it call Notion with `curl` from the `bash` tool. She stored the key in a vault, Anthropic's credential store. When the agent prints `NOTION_API_KEY`, the value looks nothing like her key, and she suspects the setup is broken.

This is how an `environment_variable` credential behaves. The sandbox, where the agent's code runs, sees only an opaque placeholder. The real value replaces it at egress, as the request leaves, and only on requests to the credential's allowed hosts.

```json
{
  "display_name": "Notion API key for sandbox",
  "auth": {
    "type": "environment_variable",
    "secret_name": "NOTION_API_KEY",
    "secret_value": "ntn_your-secret-here",
    "networking": {
      "type": "limited",
      "allowed_hosts": ["api.notion.com"]
    },
    "injection_location": { "header": true, "body": false }
  }
}
```

A request to `api.notion.com` carrying the placeholder verbatim in a header gets the real key. Requests to other hosts get no substitution. This credential type is not yet supported in self-hosted sandboxes.